**Q: I've built plenty of webhook receivers and the signature check always comes first. I take it the Zoom plugin's example does the same before answering Zoom's URL validation?**

No, the order is reversed there. In the webhook example from the Zoom plugin (anthropics/knowledge-work-plugins), the URL validation challenge, which arrives as the event `endpoint.url_validation`, is handled before the signature check runs. The handler computes a hex HMAC-SHA256 of `payload.plainToken` using `ZOOM_WEBHOOK_SECRET`, then replies with JSON holding the original `plainToken` and the hash as `encryptedToken`.

```javascript
if (req.body.event === 'endpoint.url_validation') {
  const hash = crypto
    .createHmac('sha256', process.env.ZOOM_WEBHOOK_SECRET)
    .update(req.body.payload.plainToken)
    .digest('hex');

  return res.json({
    plainToken: req.body.payload.plainToken,
    encryptedToken: hash
  });
}
```